# Glossary: approval terms in the browser toolset

The terms below belong to the browser toolset class, which is in beta in the Claude Python and TypeScript SDKs. The class connects Claude's browser use tool to a driver, the code that operates the browser.

**Member.** One action of the toolset, such as `navigate`, `left_click` or `type`.

**`confirm`.** A constructor option that takes a callable, through which application code or a person approves or blocks actions. When it is supplied, the SDK consults it ahead of every call that is about to execute, whichever member is involved. When it is left out, no approval is requested.

**Gated members.** `javascript_exec` and `file_upload`. Both are disabled until the developer turns them on, and turning either on without a `confirm` callable makes the constructor raise a configuration error.

**`confirm: null`.** A TypeScript setting that avoids the configuration error. It is not a way to skip approval: the SDK then refuses every call to every member, including ungated ones such as `navigate`.

**`BetaConfirmContext`.** The argument that `confirm` receives. Python imports it from `anthropic.tools.browser`, and TypeScript imports it from `@anthropic-ai/sdk/helpers/beta/toolsets`. It carries `member`, `input` and `tab_url` (`tabURL` in TypeScript). The URL can be missing, so the callable needs a path for a tab that has none. Python turns the input into a dictionary with `context.input.to_dict()`, and TypeScript uses `ctx.input` as it is.

**Escaping.** The step before a person is shown the member, the page's URL and the call's input. The URL and the input can both hold text from the page, so every character outside printable ASCII in them is escaped first. In Python:

```python
def shown(value: object) -> str:
    return json.dumps(value, ensure_ascii=True, indent=2)
```